Before recommending any data add-on to his team, a medical librarian at a teaching hospital asks two questions: who stands behind the data, and is it a live feed or a fixed snapshot?

For the AdisInsight connector, the listing in the Claude marketplace addresses both. On the first question, it says the database is powered by Springer Nature. On the second, it says that the connector gives Claude real-time access to that database.

The listing also describes the database as "the world's most comprehensive pharmaceutical drug and clinical trial intelligence database." That description is the listing's own claim, so the librarian quotes it with that attribution in his note to colleagues. His summary reads: AdisInsight, powered by Springer Nature, real-time access for Claude, covering pharmaceutical drugs and clinical trials.